A `tool_use` block is the part of a Claude API response that requests a tool call, but finding one in a streamed response does not make it safe to execute. A `refusal` stop can cut the block off partway through its input. A `max_tokens` stop can leave a truncated input that the Python SDK still parses as a valid partial object. The remedy for `max_tokens` truncation is to retry the request with a higher `max_tokens`.

```python
if response.stop_reason in ("end_turn", "refusal") or not tool_uses:
    break  # nothing to run
if response.stop_reason == "max_tokens":
    raise RuntimeError("tool input truncated; retry with a higher max_tokens")
```